**`details.content` in a flagged message read**

`details.content` holds the stored request and response for a flagged message read through the Safety Cases API (beta, part of Anthropic's Compliance API). It has a `type`, such as `create_message`, plus `request` and `response`. When no response was stored, `response` is `null`. Here is an example:

```json
"content": {
  "type": "create_message",
  "request": {
    "model": "claude-opus-5-6",
    "max_tokens": 1024,
    "messages": [{ "role": "user", "content": "Hello, Claude" }]
  },
  "response": {
    "id": "msg_01XFDUDYJgAACzvnptvVoYEL",
    "type": "message",
    "role": "assistant",
    "content": [{ "type": "text", "text": "Hello! How can I help you today?" }]
  }
}
```